# Why project spend reports move over time

The Usage and Cost Analytics API on Claude Platform (beta, header `analytics-usage-cost-2026-08-24`) can report usage and cost by project and by project tag. Time affects these reports in two ways: it splits a project across rows, and it can revise rows that were already read.

## One project, several rows

A request that sets `time_bucket_width` (Java and PHP: `timeBucketWidth`; C# and Go: `TimeBucketWidth`) returns a separate row for each period. Grouping by another dimension has a similar effect, with a row for each combination. In both cases the project's ID and tag value repeat from row to row.

Rows that share an ID but differ in tag value have another explanation. The project's tag value was set, changed, or removed during the requested range, and every value with usage or cost attached receives a row of its own.

## Past months are never marked final

No fixed date closes a month, so changes to a past month's rows are expected. Two reassuring signs fall short of proof. The rows can add up, and the response's `data_refreshed_at` timestamp can be later than the end of the month, while the month is still incomplete.

The organization's total helps to identify what happened:

- **The total changed too.** Usage and cost were updated under the API's data freshness rules, which allow later changes.
- **The total stayed the same.** Usage may have moved between projects. Some usage from before December 15, 2026 (UTC) can change projects, and a move of this kind doesn't alter the organization's total.